An open-source maintainer has started using AI tools to hunt for bugs in her project and is shipping fixes faster than ever. She asks a colleague whether this finally puts defenders ahead. Anthropic's guide "Zero Trust for AI agents" gives a two-sided answer. Defenders who adopt frontier AI tools do find and fix bugs faster. Attackers move faster too, and the guide names two routes. Some adopt the same tools themselves. Others simply wait for defenders' patches and reverse-engineer them into exploits, working backward from the fix to the flaw it closed. By the guide's account, then, the maintainer's speed is real, but each patch she publishes can also serve as starting material for an attacker.